Suppose Claude calls a slow test-running tool through the Messages API and the required `package` input is absent or is not a string. An async tool loop, the code that runs slow tools in the background, launches nothing in that case. It replies with a `tool_result` block for the call's `tool_use_id` whose content names the problem, for example "Missing input: package". The block marks the outcome with `"status": "failed"`.